**A command that halts and names your credentials**

When the Claude Platform CLI, `ant`, refuses to send a request and reports which non-Bedrock credentials are active, you may have run a command that works only on Amazon Bedrock. Such commands target `https://bedrock.{region}.amazonaws.com/anthropic`, and with other credentials in use they halt before any request leaves the machine. The check is skipped only when `--base-url` is given on the command line with credentials that go there. These Bedrock-only commands are the `beta:bedrock:*` family, such as `ant beta:bedrock:agents list`.